A vault ID is what a Claude Managed Agents (beta) session receives when it should authenticate to third-party services for a particular end user. The setup has three steps: create a vault for that user, add credentials to it, and reference the vault by ID at session creation. A vault is the collection of credentials associated with one end user. Since each credential is registered a single time, the application does not transmit tokens on every call and does not have to operate a secret store of its own.